# Evaluations and Interactions Compared in the Zoom Quality Management API

The Zoom plugin in Anthropic's knowledge-work-plugins repository lists six operations for the Zoom Quality Management API in its `quality-management.md` reference. They fall under two tags, or groupings, named Evaluations and Interactions. Each tag holds three operations, and all paths begin with `/qm/`, but the two groups are shaped differently.

| Tag | Method and path | What it does | Operation ID |
|---|---|---|---|
| Evaluations | `GET /qm/automated_evaluations` | Lists automated evaluations | `ListAutomatedEvaluations` |
| Evaluations | `GET /qm/evaluation` | Lists evaluations | `Listevaluations` |
| Evaluations | `GET /qm/evaluation/{evaluationId}` | Views evaluation detail | `EvaluationDetail` |
| Interactions | `GET /qm/interactions` | Lists interactions | `ListInteractions` |
| Interactions | `POST /qm/interactions` | Adds an interaction | `Addinteraction` |
| Interactions | `GET /qm/interactions/{interactionId}` | Views interaction detail | `InteractionDetail` |

**Methods.** All three Evaluations operations are GET requests. Interactions has two GET requests and one POST, and that POST is the only non-GET operation among the six.

**Lists.** Evaluations offers two list operations, one for automated evaluations and one for evaluations. Interactions offers a single list.

**Paths.** Evaluations uses three distinct path templates. Interactions uses two, because listing and adding share `/qm/interactions`. That sharing is why six operations fit on five path templates.

**Wording.** The evaluation list and detail paths use the singular "evaluation", while the interaction paths use the plural "interactions".

Both tags have one detail operation that takes an identifier in the path: `{evaluationId}` for an evaluation and `{interactionId}` for an interaction.